**Q: I'd like to change the settings of just the judge in math-proof's siege skill and leave the workers alone. If I put my own copy called `math-proof-judge` in my project's agents directory, will it be picked over the plugin's?**

Yes, that is the intended way. The siege skill (`/math-proof:siege`) chooses a name separately for each of its three seats: judge, worker and deep worker. It uses the bare name, such as `math-proof-judge`, if the agent list offers it, and otherwise the plugin-scoped name, such as `math-proof:math-proof-judge`. A bare-named copy in the user's or the project's agents directory is meant to win. Mixing the forms is fine, so your bare judge can run alongside the scoped workers. The orchestrating session records the name used for each seat in state.md.